Deleted content cannot be fetched from the Compliance API, so an organization that must retain chats or cloud session transcripts after deletion (a legal hold is one example) has to archive chat, file, artifact and remote session content as it ingests it. No default period determines how long cloud transcripts last. Users control them by default, and the organization's retention policy additionally covers sessions that Claude starts from a chat. These terms describe remote session transcripts, with Claude Tag sessions following separate rules.